**Q: My understanding is that archiving a Claude Managed Agents environment won't kill the sessions currently running in it. Have I got that right?**

Yes. An environment, the definition of where sessions run, becomes read-only when you archive it, and running sessions continue.

Deletion is stricter: Claude Managed Agents lets you delete an environment only if no sessions reference it. The remaining lifecycle operations are list and retrieve. When you create a replacement, keep in mind that an environment's `name` must be unique per organization and workspace.